**Who may bring the copyright claim**

A copyright claimant has to be either the owner or an exclusive licensee with standing, and four complications bear on that question: work made for hire, joint authorship, assignments and termination rights. Flagging each of them is Claude's assigned job in the copyright mode of `/ip-legal:infringement-triage`, from Anthropic's claude-for-legal repository. Those ownership points appear in the final memo as threshold notes beside registration and safe harbor. The memo also carries the flagged factors, routing that follows the practice's enforcement posture, and a fair-use balance marked "the triage does not conclude".